"All four gates are still with the estimator" is a true reply to a question about sign-off, but it tells the person nothing. The useful reply lists every gate with its step and the estimator's action there, and each pause in the chain is reported with its gate and step named. What a yes does and does not cover is spelled out separately in the plugin's `shared/approval-gates.md`. These instructions to Claude come from the `rfq-to-quote` skill in Anthropic's Claude for Manufacturing plugin.